How much did the subtitling team spend on Claude compared with the programming team? A film festival's finance lead asks this every quarter, and the developer answers by guessing from a spreadsheet of which staff work in which claude.ai project.

The Usage and Cost Analytics API can supply the split. On December 10, 2026, it added breakdowns of usage and cost by claude.ai project and by project tag, a label that classifies an organization's usage and cost. A breakdown by project shows what each individual project used. A breakdown by project tag suits the finance question when each team's projects carry the same tag.

The capability launched in beta for Claude Enterprise organizations with access to project tags, so the festival needs both before the developer retires the spreadsheet.